"Your PDFs are private and temporary by default, and never used for training" is the commitment about uploaded files that appears in the Claude marketplace listing for CiteLLM, a PDF citation connector for Claude. The claim comes from CiteLLM itself. Access to the service is through a Google sign-in, which is the login method its listing names.